# How to remove the Claude Code VS Code extension and the data it leaves

Uninstalling the Claude Code VS Code extension leaves Claude Code's data on the computer, and the Claude Code CLI can bring the extension back. These steps cover both.

1. **Log out.** The saved login survives an uninstall, and the CLI uses it too. Type `/logout` in the prompt box before uninstalling, or run `claude auth logout` from the standalone CLI at any time. Logging out also discards saved MCP server logins and plugin secrets.
2. **Block the reinstall, then uninstall.** The CLI reinstalls the extension when you run `/ide` from an external terminal while VS Code is running. Before v2.1.318, starting `claude` in the integrated terminal did the same. Set the `autoInstallIdeExtension` key to `false` in `~/.claude.json`, then uninstall.
3. **Clear VS Code settings.** Run **Preferences: Open User Settings (JSON)** from the Command Palette and delete the `claudeCode.*` lines.
4. **Clear sessions and Claude Code settings.** Sessions remain in `~/.claude/projects` and settings in `~/.claude/settings.json`, and the CLI reads both. Running `claude purge`, which needs the standalone CLI, deletes one project's sessions and related local data. A setting is removed by deleting its key from the file.
5. **Delete the extension's storage directory.** This removes your bookmarks and each session's saved permission mode. The commands below are for a local VS Code window.

macOS:

```bash
rm -rf ~/Library/"Application Support"/Code/User/globalStorage/anthropic.claude-code
```

Linux:

```bash
rm -rf ~/.config/Code/User/globalStorage/anthropic.claude-code
```

Windows PowerShell:

```powershell
Remove-Item -Recurse -Force "$env:APPDATA\Code\User\globalStorage\anthropic.claude-code"
```